**Q: We monitor Cowork with OpenTelemetry. Will scheduled tasks that run in the cloud still show up in our export after Claude Enterprise is on a customer-managed key?**

They won't. In a Claude Enterprise organization with a customer-managed encryption key (CMEK), OpenTelemetry export from Cowork sessions in the cloud is off.

The unified Claude experience, which brings chat and Cowork together, has two kinds of activity that fall under this rule. One is cloud runs of scheduled tasks, which is your case. The other is the part of a chat that runs in the cloud. Neither is exported through OpenTelemetry under CMEK, so any dashboards built on that export will lack those cloud sessions.